**External sharing** is the claude.ai setting that lets organization members publish artifacts, the interactive pages Claude Code creates from a session, to public links that anyone can view without signing in. It sits under the **Artifacts** toggle in **Organization settings > Artifacts**, and an Owner turns it on. Public sharing is off by default on Team and Enterprise plans. Members of an organization that uses customer-managed encryption keys (CMEK) can't share artifacts publicly.